**Batch content moderation with the Claude API**

Content moderation means deciding whether user-generated text, such as a comment, breaks a policy. The simplest design with the Claude API sends one request per comment. When decisions are not needed in real time, a cheaper design is available: place several user messages in the context of one prompt and ask Claude which of them should be moderated.

In this pattern, one call to `client.messages.create` covers the whole batch. Anthropic's Python example packages the work in a function with the signature `batch_moderate_messages(messages, unsafe_categories)`. The first argument holds the texts to evaluate. The second lists the kinds of content that count as unsafe, such as Hate or Violent Crimes. Both go into the same prompt.

The prompt asks Claude to answer with a JSON object and nothing else. That object has one key, `violations`, whose list covers every message that contains a violation:

```
{
  "violations": [
    {
      "id": <message id>,
      "categories": [list of violated categories],
      "explanation": <Explanation of why there's a violation>
    }
  ]
}
```

Each entry identifies the offending message, names the categories it violates and explains why.

Batch size involves a trade. Putting more messages into each call can bring costs down, but it might also reduce the quality of the decisions slightly. The best size depends on the application's needs, and finding it might take some experimentation.